**Linking an Unlinked customer again**

A user profile that reads **Unlinked** in the Claude Console had a connection that has since ended. To link that customer again in Linked billing, part of Claude Platform OAuth (beta), send them to approve again with their existing user profile. No unlink step is needed, because there is nothing to unlink. Don't create a new profile for them, as that would split their usage history.